Jamf's self-evaluation skill, which its engineering team built in Claude Cowork to turn a performance review spreadsheet into a guided conversation, typically runs 60 to 90 minutes per session. A visible checklist tracks progress along the way. According to Jamf software engineer Nick Benyo, the skill generates two things at the end: a file that the engineer can review and paste back into the original spreadsheet, and a summary report with a level assessment and a development plan.